# Code review: building a resuming request with Resumable Messages

This change adds turn continuation on the Claude API using the Resumable Messages beta (header `resumption-2026-10-08`). After a `max_tokens` stop, the code sends a resuming request with the appended blocks and the resumption token from the stopped response. It overrides these fields from the first request:

```json
{
  "max_tokens": 8192,
  "stream": true,
  "server_timeout_minutes": 10
}
```

**Comment 1, blocking.** All three fields may change on a resuming request, but `10` is out of range. `server_timeout_minutes` shortens the 60-minute default for how long the API works on one request, and it takes an integer from 15 to 60. It belongs at the top level, as here, and needs the beta header.

**Comment 2, blocking.** The retry path drops one of the other beta headers from the first request. The beta headers must stay the same, as must the user profile, the complete blocks, and every field outside the changeable list.

**Comment 3, approved.** Refreshing the authorization tokens in `mcp_servers` is permitted. So is sending the latest `container` ID, which is an exception to the keep-the-same rule. The other exceptions are the changes documented for other features and for refusals and fallback.

**Comment 4, caution.** A config flag toggles `thinking.block_binding` between requests. The setting can change, but if the change alters the blocks Claude sees, a token from a `max_tokens` or server timeout stop leads to `resumption_request_changed`. Please hold the flag steady during a turn.